Config overrides in the beta browser toolset of the Claude API are defined action by action, with a separate object type for each. Overrides for `left_click` are described by `BetaBrowserLeftClickConfig`, and those for `key` by `BetaBrowserKeyConfig`. For `javascript_exec` the object is `BetaBrowserJavaScriptExecConfig`, for `hover` it is `BetaBrowserHoverConfig`, and for `hold_key` it is `BetaBrowserHoldKeyConfig`.